**Annotated listing: a study-notes command that streams from Claude in Python**

The function below sends a topic to `claude-opus-5-6` through the Claude API Python SDK, prints the notes while they are written, and reports their token count. `client` is the SDK client.

```python
import anthropic

def study_notes(client, topic):
    try:                                                    # (1)
        with client.messages.stream(
            model="claude-opus-5-6",
            max_tokens=64000,
            messages=[{"role": "user", "content": f"Write study notes on {topic}"}]
        ) as stream:
            for text in stream.text_stream:
                print(text, end="", flush=True)             # (2)
            final_message = stream.get_final_message()      # (3)
            print(f"\n\nTokens used: {final_message.usage.output_tokens}")  # (4)
    except anthropic.APIConnectionError:                    # (5)
        print("\nConnection lost. Please retry.")
    except anthropic.RateLimitError:
        print("\nRate limited. Please wait and retry.")
    except anthropic.APIStatusError as e:
        print(f"\nAPI error: {e.status_code}")
```

(1) The `try` surrounds the entire `with` block, which covers both opening the stream and reading from it.

(2) `text_stream` yields the text in chunks. The `flush=True` argument puts each chunk on screen immediately and should always be present; `end=""` keeps the chunks from being split by newlines.

(3) One request serves two purposes. After the loop, and still inside the `with` block, `get_final_message()` returns the full message.

(4) The output token count comes from that final message, at `usage.output_tokens`.

(5) Three failures get three responses. A lost connection calls for a retry, a rate limit calls for a wait before the retry, and any other API status error is reported through `e.status_code`.

One consequence of streaming is visible to the user. If the stream is interrupted, the notes already printed may be incomplete, so the text above an error message should not be taken as the finished set.